On his first day, an intern clones the team's meeting bot, presses Build in Visual Studio, and is stopped by this message: "Cannot open include file 'json/json.h'".

In a Zoom Meeting SDK project on Windows, that error means the include path for the jsoncpp library is not configured. The Windows reference in the Zoom plugin, part of Anthropic's knowledge-work-plugins repository, starts the fix with vcpkg, the C++ package manager. He makes sure that jsoncpp is installed:

```powershell
.\vcpkg install jsoncpp:x64-windows
```

He then opens the project's C/C++ settings and adds this folder to Additional Include Directories, so that the compiler can find the header:

```
C:\vcpkg\packages\jsoncpp_x64-windows\include
```

The reference also gives an alternative: go to Project Properties → vcpkg and set Use vcpkg manifest to Yes.